The error came with a blank explanation. A developer at a landscaping firm looked up why his planting-schedule plugin's check had errored, found an empty value, and assumed the response was broken.

In Claude Platform's Plugins API, that value has a meaning. When a content scan's `status` is `errored` and its `reason` is `null`, a compliance configuration, such as customer-managed encryption keys or zero data retention, prevented the scan.

No new scan can run while the configuration is in place, so trying for one is pointless. He stores a new version instead. That version is not scanned, and it reads:

```
content_scan: null
```

These are two different nulls: one is the `reason` inside an errored scan, and the other is the whole `content_scan` of an unscanned version. After the configuration is gone, he gets a new scan.